**Q: I'm writing error handling around the sign-out call in the Claude platform's beta organization Users API. What error codes should I expect, and with what HTTP statuses?**

Six sign-out error codes are documented for `POST /v1/organizations/users/{user_id}/sign_out`, split across two statuses.

Two come with HTTP status 400: `cannot_sign_out_primary_owner` and `cannot_sign_out_self`.

Four come with HTTP status 403: `cannot_sign_out_managed_member`, `cannot_sign_out_membership_admin`, `cannot_sign_out_owner` and `cannot_sign_out_privileged_member`.

The 400 pair covers trying to sign out the organization's primary owner or the user the API key or token belongs to. The 403 group covers members whom this particular API key or token, or the person it belongs to, is not permitted to sign out. Since several codes share a status, branch on `error_code` to tell them apart.